An in-house lawyer at a freight company wants an element-by-element proof outline for a contract dispute, and she wonders whether she has to retype her role, her preferred header and the case background first. The `/claim-chart` skill, part of the litigation-legal plugin in Anthropic's claude-for-legal GitHub repository, tells Claude to load that context from files before charting. One file is her practice profile:

`~/.claude/plugins/config/claude-for-legal/litigation-legal/CLAUDE.md`

The profile supplies her role, work-product header, decision posture, document storage and case-theory scaffolding. The other file is the active matter's `matter.md`, which holds the claims, defenses, side, jurisdiction, phase and theory for that particular case. The profile describes how she practices in general, and `matter.md` describes the dispute being charted.